When listing remote (cloud) sessions in Anthropic's Compliance API, the response supplies owner, organization, status, timestamps, and `product_surface`, plus one more field that matters for automated Cowork work. A scheduled Cowork task running in the cloud produces remote sessions owned by whoever owns the task. To learn which task's run started a given session, read `scheduled_task_id` from that list response.